**Ctrl+Y in `/skills` (Claude Code 2.1.359)**

Ctrl+Y in the `/skills` list became an upload shortcut in Claude Code 2.1.359, released January 5, 2027. Pressing it on one of your own skills, or on one of the project's skills, uploaded that skill to your claude.ai account. The uploaded skill could then be used in claude.ai and in Claude Code on your other computers. Ctrl+Y also gained a second job in that release: when a skill saved to your Claude account from `/skills` had changes on your computer, Claude Code showed a notice, and Ctrl+Y updated the saved skill with one key.